**Listing a thread's events in the Claude API**

When the goal is a list of the events in a single session thread, the Claude API's beta sessions API offers a GET request whose path ends in `/events`. The caller fills in the ID of the session and the ID of the thread within it:

```http
GET /v1/sessions/{session_id}/threads/{thread_id}/events
```

That operation goes by the name List Session Thread Events.